**I set `version` in the marketplace entry for my `command`-source plugin, the way I do for all my other Claude Code plugins, and it had no effect. What am I missing?**

Command sources follow their own rule, and the marketplace entry's `version` is ignored for them. Claude Code always derives the version from what the command produced. The result takes one of two forms. If the plugin's manifest sets no version, you get a 12-character hash by itself. If the manifest does set one, the version is `<manifest version>-<hash>`. The order used for other source types, manifest first, then marketplace entry, then a value from the source type, doesn't apply here. To get a readable version string into the result, put it in the manifest.